The /chronology skill, part of the litigation-legal plugin in Anthropic's GitHub repository anthropics/claude-for-legal, builds a timeline of dated events for a legal matter and saves it as `chronology.md`. When that file already exists, the skill tells Claude to work incrementally. Claude is to read the prior version, build a new chronology from the current sources, and diff the new build against the old one. The instructions then say to preserve the prior version number, write the new version as `v[N+1]`, and output a summary of what changed.